Managed settings in Claude Code give an administrator several controls that are useful when preparing for the HIPAA configuration on a Claude Enterprise plan. They can direct developers to sign in with a Claude Enterprise account, block cloud providers and gateways, and set how many days every computer keeps local session data. They don't depend on the HIPAA configuration, and they apply whether or not it is in effect.